**Q: So if I close the Claude app, my Home Screen widget keeps updating anyway? I don't want to stare at stale info all day.**

Yes, with one condition. Claude's Home Screen widgets, announced in beta on December 14, 2026, continue to update when the Claude app is closed, and they usually refresh every 15 to 60 minutes. The condition concerns long absences: if you don't open the Claude app for seven days, updates from Claude and from the widget's connected app pause. They stay paused until you open the app again. A widget that has stopped updating after a week without the app being opened fits this rule.